Curl's `--aws-sigv4` option takes a signing string, and its final part names the service being called. For listing Managed Agents sessions on Claude Platform on AWS (the beta List Sessions endpoint of the Claude API, `GET /v1/sessions`), the string opens with `aws:amz`, then gives the AWS region, then the service:

```
aws:amz:$AWS_REGION:aws-external-anthropic
```

The service name to put in that last position is `aws-external-anthropic`.